A cloud database hosting company began with four support queues and now has eighty, divided by engine, failure type and team. Its router calls Claude Haiku 5.5 (`claude-haiku-5-5`) through the Claude API, and the engineer who owns it wonders whether the task has outgrown that choice.

Three conditions can justify switching ticket routing to the larger Sonnet model:

- Classifying a ticket requires deep subject matter expertise.
- The number of intent categories, meaning the labels a ticket can receive, is large.
- Reaching the right label takes complex reasoning.

Eighty queues fit the second condition, and tickets about replication failures may fit the first. Sonnet is an option in these cases, not a requirement. Claude Haiku 5.5 is the fastest and most cost-effective current model, so the engineer weighs cost and response time against accuracy before making the change.